**Error codes in the Claude API's Organization reference**

The Claude API's Organization reference defines five error codes. Each has an HTTP status and its own details object, and that object carries the `error_code` value.

| `error_code` | HTTP status | Details object |
|---|---|---|
| `org_member_limit_exceeded` | 400 | `OrgMemberLimitExceededErrorDetails` |
| `api_key_requester_unconfirmed` | 403 | `APIKeyRequesterUnconfirmedErrorDetails` |
| `rbac_role_not_found` | 404 | `RBACRoleNotFoundErrorDetails` |
| `concurrent_membership_change` | 409 | `ConcurrentMembershipChangeErrorDetails` |
| `change_outcome_unknown` | 503 | `ChangeOutcomeUnknownErrorDetails` |

For example, `RBACRoleNotFoundErrorDetails` holds `error_code: "rbac_role_not_found"`.